Picture a support assistant with a large cached system prompt and hand-written logic that resends refused requests to a second Claude model. Its developer would like those retries to cost less, and would like a half-finished reply to be completed, not restarted. Custom retry code, long cached context and continuation of a partial answer are the three stated uses of fallback credit, the Messages API beta enabled by sending `fallback-credit-2026-07-01` on the original request and the retry.